The build keeps failing on a small Go tool that sends lecture transcripts to Claude for a tutoring startup. The developer guessed at the method name for putting a file on the server, trying `New` first and then `Create`, and the compiler rejected both.

In the Anthropic Go SDK, the Files API method for this is `client.Files.Upload`. It is not named `New` or `Create`. Its params struct is `anthropic.FileUploadParams`. The Files API is out of beta, so the call takes no beta header, and this usage needs SDK 1.65.0 or later.

```go
f, _ := os.Open("./lecture.txt")
defer f.Close()

meta, err := client.Files.Upload(ctx, anthropic.FileUploadParams{
    File: anthropic.File(f, "lecture.txt", "text/plain"),
})
```

With `Upload` and `FileUploadParams` in place, the returned `meta.ID` identifies the transcript for later message requests.